The Clips reference (`clips.md`) in the partner-built Zoom plugin for Claude names two addresses for the Zoom Clips API. The canonical OpenAPI JSON document, which defines the Clips endpoints, is at https://developers.zoom.us/api-hub/clips/methods/endpoints.json. The base URL for the API is:

```
https://api.zoom.us/
```

For authentication details, the same reference points to a separate file, `authentication.md`.